**Questions about logging tool failures from Claude Code**

These answers cover the JSON input of `PostToolUseFailure`, the Claude Code hook event for tools that started executing and failed.

**What can a failure log record?**
The hook receives `tool_name` and `tool_input`, just as a `PostToolUse` hook does. Error information arrives as top-level fields: the `error` string, plus the optional `is_interrupt` and `duration_ms`. Calls to MCP tools also include the `mcp_server` object. A failed `npm test` call in Bash might deliver `"error": "Exit code 1\nError: Cannot find module 'express'"`.

**Does `duration_ms` show how long the user waited?**
No. It gives tool execution time in milliseconds and leaves out time spent in permission prompts and `PreToolUse` hooks. Because the field is optional, the logger should tolerate its absence.

**Is `error` what Claude saw?**
Generally it is the same text that Claude receives as the failed tool's result.

**Can failures be grouped by their error text?**
Only part of the text is dependable, since the format differs by tool and by failure. Group on `tool_name`, `is_interrupt` and the `Exit code N` first line. Store the remainder for people to read, and do not parse it as a stable format.

**Why is the middle of a long error missing?**
Claude Code truncates long strings in the middle and marks the cut with `... [N characters truncated] ...`.

**Did the tool print every line in the string?**
Not always. Claude Code can insert its own lines, for example `Command timed out after 2m 0s`.